**Q: Before I tell the team that the new variant is cheaper and faster on the Claude API, is there a caching sanity check I should run on the eval data?**

Yes: compare cache-read share between the variants, using the cache-read token counts recorded from each response's `usage` block. With prompt caching, one variant may have run against a warm cache while the other ran cold. In that case part of the cost and latency gap is an artifact of run order and says nothing about the variants themselves. If the shares differ materially, flag the comparison when you report it, because the two runs were not measured under comparable conditions.